**Q: We'd like a soft launch: QA tries Claude login this week, the public gets it later. Do we have to build our own gate for that?**

The default state of the app already works that way. When you register an OAuth app for signing in with Claude (the beta feature that lets people log in with a Claude account), it starts out in testing. During testing, the app's test users are the only people who can sign in, so your QA staff must be test users of the app.

Opening the door to everyone else takes two actions. You publish the app, and Anthropic reviews it. The public date therefore depends on that review as well as on your own readiness.